A `budget` of type `limit` puts a spending cap on a Claude Managed Agents (beta) session, and workflow runs started in that session count toward it. The cap sits in `max_list_cost` as an `amount` string and a `currency`. The amount is read in cents: "2500" is $25.00 and "500" is $5. In the Python SDK it is an argument to `client.beta.sessions.create`:

```python
budget={"type": "limit", "max_list_cost": {"amount": "2500", "currency": "USD"}}  # $25.00
```